**Two buttons aren't enough**

Omar is writing a desktop assistant for a clinic's front desk. When a scheduling server asks staff to pick a room, his dialog offers Submit and Close. A receptionist points out that closing the box because the phone rang is not the same as refusing to answer.

The Model Context Protocol (MCP) makes that distinction. The dialog shows an elicitation request, a server's mid-request question to the user, and protocol version `2026-07-28` gives the user three responses:

- `accept`: the user provides the information through UI controls such as text fields, dropdowns or checkboxes.
- `decline`: the user explicitly refuses to provide it.
- `cancel`: the user dismisses the request without making a choice.

Omar maps Submit to `accept`, adds a Decline button for `decline`, and maps Close to `cancel`. His client reports the outcome in the `action` field of the matching `inputResponses` entry when it retries the original request.